An e-commerce team wants product descriptions scored against a checklist (under 80 words, materials named, no superlatives) by a separate grader. On their self-hosted Claude Managed Agents server, the request that sets this up returns a `400` error.

The feature they tried is outcomes, in which a grader checks the agent's work against a rubric. Outcomes aren't available on a self-hosted Claude Managed Agents server, and sending a `user.define_outcome` event produces exactly that `400`. The alternative is to describe the task in a `user.message` event. With the Python SDK, in a terminal pointed at the server:

```python
import os

from anthropic import Anthropic

client = Anthropic()

client.beta.sessions.events.send(
    os.environ["SESSION_ID"],
    events=[
        {
            "type": "user.message",
            "content": [
                {
                    "type": "text",
                    "text": "Write the lamp description. Under 80 words, name the materials, no superlatives.",
                }
            ],
        },
    ],
)
```

The checklist becomes part of the instructions, and no grader scores the result.